# Briefing: what `anthropic_telemetry_destinations` returns and what it withholds

The `anthropic_telemetry_destinations` data source in the Anthropic Terraform provider reports on the destinations that receive an organization's exported traces. Some details come back as registered, and others never come back.

**Returned for each item.** All attributes are read-only. Identity is given by `id` (a unique `tdst_...` value) and `display_name`, which is null if no name was set. Timing is given by `created_at` and `updated_at`. The remaining attributes are `endpoint_url`, `header_names`, `state`, `traces` (settings for the traces the destination receives), `workspaces` (the organization's workspaces that it covers) and `delivery_health` (the most recent delivery results).

**Returned exactly as registered.** `endpoint_url` is the base URL of the destination's OTLP/HTTP endpoint, unaltered. A per-signal path such as `/v1/traces` is added by the API on delivery unless `traces.endpoint_url` is set, so the value read from `endpoint_url` can differ from the address that traces are posted to.

**Withheld: header values.** A destination can have registered request headers. Their values are write-only and are never returned, so `header_names` lists the names alone. The data source can confirm that a header is registered but cannot show what it holds.

**Withheld: failure detail.** The `last_error` message in delivery health describes the most recent failed delivery. Four things never appear in it:

- the endpoint's response body
- a header value
- a network address
- TLS details

To interpret a message, use Anthropic's OpenTelemetry export guide, which covers the likely cause of each error.